In the litigation-legal plugin of Anthropic's claude-for-legal repository, the `brief-section-drafter` skill sets four marks for a good brief section: it is consistent with the case theory, cited to the record, written in house style, and checkable. The skill limits its own role to the first draft, putting the emphasis on the word *draft*, and leaves the editing to a partner.